**Q: Which tools does the commerce-agents storefront MCP server actually expose? Full list, please.**

The storefront-mcp-server in anthropics/commerce-agents, which a hosted shopping agent on Managed Agents calls, serves 13 tools. For products there are `search_products` and `get_product_details`. The cart has `get_cart`, `add_to_cart`, `update_cart_item` and `remove_from_cart`. Preferences and memory are covered by `get_preferences`, `save_memory` and `recall_memories`. Orders use `get_orders` and `get_order_status`, and the last two are `search_policies` and `get_fulfillment_options`. Four of the 13 are writes: `add_to_cart`, `update_cart_item`, `remove_from_cart` and `save_memory`. The other nine are reads.